A developer moves to a new laptop and finds that the secret for calling Claude was never saved anywhere. Returning to the Claude Console will not reveal it, because the whole value was displayed only once, at creation. The way forward is to create a new key, copy it while it is on screen, and store it safely, with a secrets manager being one suitable home. This one-time display applies to the Developer API key used with the Claude API.